**Q: I built our internal LLM gateway to forward message requests and nothing else. The base URL is right, yet sign-in in the Claude Office add-ins stops with an error. What am I missing?**

Probably the model list route. When the Claude for M365 add-ins (Excel, PowerPoint, Word, Outlook) connect to a gateway with this setting:

```
gateway_api_format: anthropic
```

the gateway must also answer this request:

```
GET /v1/models
```

If that call fails, sign-in stops with an error. Add the route to your gateway and have it list your Claude models, because a response with no Claude models usually leaves users at an "Enter model name" screen. Keep the URL field set to the base URL, without `/v1/messages`.